**Q: My transcripts need to show who said what. Am I right that the Zoom Meeting SDK for Linux has a separate callback for each participant's audio?**

Yes. The Zoom plugin's Linux transcription bot guide (anthropics/knowledge-work-plugins) shows a per-user callback next to the mixed-audio one:

```cpp
void onOneWayAudioRawDataReceived(AudioRawData* data, uint32_t node_id) override {
    // Per-user audio (optional - for speaker diarization)
    // node_id identifies the speaker
}
```

Here `data` holds one user's audio and `node_id` identifies the speaker. The guide marks this callback as optional and gives its purpose as speaker diarization, which means attributing speech to individual speakers. In the example the body contains only those two comments, and the audio sent for transcription comes from `onMixedAudioRawDataReceived`.